**Two charges for one turn on Claude Fable 5 and Claude Opus 4.8**

Paying twice for a single conversational turn is expected when a classifier block on Claude Fable 5 was billable and the application then retried on Claude Opus 4.8. One charge belongs to the blocked attempt, the other to the retry. What softens the retry's prompt-cache cost is cache-read pricing for the fallback input tokens, in place of a cache write. It comes automatically with server-side fallback and otherwise through redeeming a `fallback_credit_token`.